Working the internal help desk, Sanjay receives two tickets from developers who typed `/model` followed by a model name in Claude Code and were turned away. The pasted messages differ, and he needs to know where each restriction was set.

Claude Code rejects `/model <name>` for a restricted model, and the session keeps its current model. The wording identifies the origin. A model disabled in the claude.ai admin console produces:

```text
Model '<name>' is restricted by your organization's settings. Run /model to choose a different model.
```

A model excluded by managed settings, through an `availableModels` allowlist or a `deniedModels` list, produces:

```text
Model '<name>' is not available. Your organization restricts model selection.
```

Sanjay can tell both developers that their sessions are still on the model they had, and that `/model` with no name shows what the organization allows.